A product manager arrives at a conference session on choosing a language model and realizes that everyone around her brought a test suite, while her team has never written one. She wonders whether she can still do the hands-on exercise.

She can. Anthropic's `anthropics/cwc-workshops` repository on GitHub holds the materials for the Picking the Right Model workshop at the Code with Claude conference, and the file `rightmodel/TAU_BENCH_SETUP.md` is written for attendees who have no eval (evaluation suite) of their own. It walks through installing τ-bench, Sierra's open-source benchmark for agentic tool use, as a stand-in.

The engineer beside her already has an eval, so the file does not apply to him. He skips it entirely and points the workshop's `eval-audit-and-sweep` skill at his own code. The workshop materials are not maintained and do not accept contributions.